`setup.skip` is the value that Argo CD users change to run setup when replacing a certificate authority (CA) they supplied to a Claude Enterprise MCP tunnel. After creating the new CA's Secret and pointing `certificates.caSecret` at it, run one full sync with `setup.skip: false`, then set it back to `true`. That sync takes the place of `helm upgrade` with `--set setup.force=true`, the method for installs managed directly with Helm, and it puts the new server certificate in service.